**Team memo: resize policy for screenshots in our UI test runner**

Our test runner attaches screenshots to Messages API requests as ordinary image blocks, asks Claude for a button's pixel position, and clicks there. This memo settles how we treat captures that are too large for the model.

**Default behavior.** With no setting, the Claude API downsizes an oversized image and processes the request. Claude's coordinates then refer to the reduced copy, and we would have to rescale them before clicking. The tolerance ends at the API's request limits, where the request fails with a validation error.

**Policy.** We shrink each screenshot before sending it and mark the block so that any remaining server-side resize becomes a rejection:

```json
{
  "type": "image",
  "source": { "type": "base64", "media_type": "image/png", "data": "..." },
  "transformations": { "oversized_image": "error" }
}
```

A marked image that is too large draws a 400 `invalid_request_error` naming its dimensions and the largest size that fits. A 1920x1080 capture, for instance, is refused by a standard-resolution-tier model with a target of 1456x819, while the high-resolution tier accepts it. The setting is per image, so a logo in the same request can keep the default, `"downsize"`. Marking never lets an image past the hard limits, such as 8,000 px on the longest side.

**Remaining conversion.** The setting only guarantees that Claude processed the size we sent. We still scale the point from that size up to the full capture. Our HiDPI test machines need one more operation, because their screenshot pixels differ from the logical coordinates used for clicking: divide by the display scale factor. With a factor of 2, capture position (1440, 540) becomes a click at (720, 270).